**Design note: one compaction allowlist for a multi-cloud Claude service**

*Context.* Our chat service will call the Claude Messages API through Claude Models on Google Cloud (Anthropic managed), Claude Models on Google Cloud (Google managed), and Microsoft Foundry (hosted on Anthropic). Long conversations will be shortened with on-demand compaction, where we send the `compaction` parameter and receive a signed summary block that replaces earlier messages.

*Decision 1: a shared allowlist.* The three targets support on-demand compaction, in beta, on identical models, so one list covers them:

- Opus: Claude Opus 5.6, 5.5, 5, 4.8, 4.7, 4.6
- Sonnet: Claude Sonnet 5.6, 5.5, 5, 4.6
- Haiku: Claude Haiku 5.5
- Fable: Claude Fable 5.2, 5.1, 5
- Mythos: Claude Mythos 5.2, 5.1, 5

Switching a Google Cloud deployment between Anthropic managed and Google managed therefore leaves the allowlist unchanged.

*Decision 2: key the allowlist by hosting, not by vendor.* A key such as "Foundry" would be too coarse. Foundry hosted on Azure supports only seven of these 17 models, with no Fable or Mythos entry, so it gets its own list if we add it.

*Decision 3: keep the beta header in one setting.* Beta headers open up experimental features and new model capabilities ahead of their arrival in the standard API, and on-demand compaction requires `compact-2026-09-04`. The request builder attaches it whenever a request sets `compaction` or carries a signed `compaction` block, so conversation turns after a summary are covered as well as the summarization call.